A newly hired in-house lawyer at a logistics company has a supplier's services contract on her desk and a binder of positions her team has agreed on over the years. She wants help comparing the two and working out who must approve any departures. Anthropic's GitHub repository anthropics/claude-for-legal includes a skill for this job: vendor-agreement-review, found at `commercial-legal/skills/vendor-agreement-review/SKILL.md` in the commercial-legal plugin, also called the Commercial Counsel plugin. The skill reviews an inbound vendor agreement against the team's playbook, meaning its recorded contract positions. It flags deviations, assesses risk, generates specific redline language (proposed edits to the contract text) and routes the matter to the right approver. The plugin's README says every output is a draft for attorney review, so she still verifies the findings and makes the decisions.